A long generation that fails or times out, leaving you with no response from Anthropic, may have lost its connection while waiting. For a non-streaming request, the Claude API sends the headers only when the response is complete, and some networks might close connections that stay idle for a certain time. A high `max_tokens` value is therefore best avoided on non-streaming calls. Requests that are expected to run long, including those made through the Anthropic TypeScript SDK, are better sent through the streaming Messages API.